**Q: New to Claude and copying an older C# snippet that uses `new() { Role = Role.User, Content = ... }`. It fails to build with the package I installed, version 13.0.0. What's the current way?**

The snippet targets v12 of the `Anthropic` C# SDK, where `MessageParam` and `BetaMessageParam` were classes with a `Role` and `Content` that you set. In v13, which uses API version `2026-10-21`, each is a union of three classes, one per role. The `Role` enums in `Anthropic.Models.Messages` and `Anthropic.Models.Beta.Messages` were removed.

Name the class for the role and delete `Role`. The class converts to the union implicitly, so no cast is needed:

```csharp
// v12
Messages = [new() { Role = Role.User, Content = "Hello, Claude" }],

// v13
Messages = [new UserMessageParam { Content = "Hello, Claude" }],
```

The shorter `new UserMessageParam("Hello, Claude")` also works.